**Q: If I delete a federated connection in Claude Tag, are its tokens revoked right away?**

No. An identity token issued by Claude Tag's federated agent access lasts 10 minutes and can't be revoked before it expires. Removing a connection stops Claude from using it, and the timing depends on the type:

- **Gateway:** Claude stops using it at once.
- **Cloud role or authorization server:** Claude stops within about a minute (current behavior, which may change).

In either case, a token issued before the removal stays valid until it expires. Your systems could therefore still be presented with a valid token for whatever remains of its 10-minute lifetime.